**Q: Handler signature and imports for an Email Agent Demo listener?**

The listener template in the listener-creator skill, part of Anthropic's Email Agent Demo, uses this import and signature:

```typescript
import type { ListenerConfig, Email, ListenerContext } from "../types";

export async function handler(email: Email, context: ListenerContext): Promise<void> {
  if (!email.from.includes("example@email.com")) return;
  await context.starEmail(email.messageId);
}
```

The handler is an exported async function that returns `Promise<void>`. Its first argument is the `Email` being processed, and its second is the `ListenerContext`, the object whose methods perform actions such as notifying, archiving and starring. The third imported type, `ListenerConfig`, types the `config` object that the same file exports. All three types come from `"../types"`.